Priya runs platform engineering at a logistics firm. Her team's MCP server sits behind an MCP tunnel, so Claude reaches the connector at a hostname on the connector's tunnel domain. She wants staff connected without each person clicking through an OAuth consent screen, but the login service still lives on the company's own domain.

The feature she needs is Enterprise Managed Auth, available on Claude Team and Enterprise plans. Claude calls it auto-connect: Claude presents a signed JWT, called an identity assertion, to the authorization server and receives an access token in return.

For a tunneled server, auto-connect works only when the authorization server is on the same tunnel. Both `issuer` and `token_endpoint` must use a hostname on the connector's tunnel domain. If either one is elsewhere, Claude refuses the sign-in, so Priya has to route her authorization server through that tunnel.